Before wiring two Claude models together, a developer has two simpler checks to run. The first measures score and spend for the model already in use at each effort level, and most workloads stop there. The second applies when that effort sweep leaves a gap in quality: run the stronger model by itself at low effort and see what it costs. A multimodel pairing has to outperform one model's entire score-versus-spend curve to be justified.